Carlos wrote a Claude Code mod, an add-on that shows a "run tests" button above the prompt. Its shortcut key worked until he installed two more mods from a marketplace. Now pressing the key in the terminal does nothing at all, even with the area focused.

The area above the prompt is the band, where each mod that draws there gets its own row. When another mod's row uses the same hotkey as his button, the key presses neither button in the terminal.

To check for a clash, Carlos turns off the other mods that draw rows, one at a time, until the key works again. The last one he turned off is the conflict. He then changes his own button's `hotkey`, or asks the other mod's author to change theirs.